What separates modeling from calculation in a high school science class? The test is whether the student can tie the equation or graph to a physical mechanism. A student who cannot do so is only calculating, which is why students have to say what every variable stands for and why the relationship has its particular form. The rule that mathematical models must explain and not decorate is a grades 9–12 non-negotiable in the science guidance of Anthropic's `k12-lesson-plan-creation` skill.